Getting delegation working first and cutting its cost second is the recommended order when an agent's work splits into independent pieces, such as several sources to research. In Claude Managed Agents (beta), the developer begins with a single agent whose only delegation target is itself, written as the roster entry `{"type": "self"}`. After that, the reading-heavy portion moves to a second agent on a smaller, less expensive model. The result is a multiagent session with a coordinator, its own copies and a low-cost worker.